**One user message to my Claude Agent SDK agent sets off a pile of tool calls and API requests. In our dashboards, how can I tell which ones came from which message?**

Use the `prompt.id` tag. With telemetry enabled in the Claude Agent SDK, each tool call and each API request emits an event tagged with a `prompt.id`, and that value lets you correlate all of the activity back to the prompt that started it.

The events go out over OpenTelemetry, so you can point the export at a stack you already operate, such as Grafana, Datadog, Honeycomb or Langfuse. The export happens only when telemetry is turned on, which involves setting `CLAUDE_CODE_ENABLE_TELEMETRY=1` along with the `OTEL_` exporter environment variables.